When an entire company needs a recap of its past week or month, Claude can write it as a newsletter that all employees will read. Instructions for producing that kind of company-wide update are kept in Anthropic's anthropics/skills repository on GitHub, inside the internal-comms skill, in the guide at skills/internal-comms/examples/company-newsletter.md.